Over a year, the system prompt behind a ski resort's guest assistant swelled with lift schedules, rental rules, lesson packages and refund policies. Now even "is the gondola open?" often triggers reasoning and a delay.

With adaptive thinking on the Claude API (Claude 4.6 and later models and Claude Mythos Preview), Claude decides when to think, and a large or complex system prompt can make it think more often than wanted. One remedy is to tell it when thinking is worthwhile:

```text
Thinking adds latency and should only be used when it will meaningfully improve
answer quality - typically for problems that require multistep reasoning. When in
doubt, respond directly.
```

Check the model first, because `effort` can be the better control. On Claude Fable 5.2, lower the effort level instead of adding this text. On Claude Sonnet 5.6, try `low` effort first.